There are two ways to put a dollar amount on a set of Claude API requests: report what the invoices said, or multiply each request's token counts by per-token rates. Anthropic takes the second route on some charts in its Claude Platform guide to optimizing cost and intelligence, using the rates it states there. A reader can recognize those charts by the words "notional USD."